# Who can see a conversation on Claude Team and Enterprise plans

Access to a staff member's Claude conversations on a Team or Enterprise plan can be examined for four audiences: colleagues, administrators, Anthropic, and people outside the organization.

**Colleagues.** Chats are private by default. Another staff member sees a conversation only when the person who had it shares it.

**Administrators.** Holding the Owner or Admin role does not let anyone browse staff conversations in the app. A few routes do reach conversation content, and the organization decides who holds them. On both plans, the Primary Owner, a role held by one person per organization, can run an organization-wide data export that contains all conversations. Memory, if the organization turns it on, is treated in a similar way: it is private to each person, yet it is included in organization data exports.

**Anthropic.** The company may process an organization's data for internal processes such as safety-related review, product support or incident response. The Data Processing Addendum gives the details.

**People outside the organization.** The only thing outsiders can see is an artifact, meaning something Claude built in a chat, such as an interactive page or tool. Even that depends on the organization's settings allowing it. Owners control two kinds of outside sharing, by email invitation and by link. The plans start from different positions on the first kind: email invitations are on by default on Team and off by default on Enterprise.

An accurate summary for staff on either plan is that Owners and Admins cannot scroll through their chats in the app, but their conversations and memory are part of what an organization data export contains.